**"From gateway" labels and nonessential traffic**

When a discovered model in Claude Code's `/model` picker reads "From gateway", the gateway supplied no `description` for it; support for such descriptions arrived in version 2.1.257. That release also stopped `CLAUDE_CODE_DISABLE_NONESSENTIAL_TRAFFIC` from preventing the discovery, on the grounds that the only thing queried is the user's own gateway. Both changes concern gateway model discovery, enabled by `CLAUDE_CODE_ENABLE_GATEWAY_MODEL_DISCOVERY=1`.